In a Python agent for a sheet-music store's codebase, the developer has gathered the outputs of the files Claude Fable 5.1 asked for. He wants to return them along with a reminder to request independent items together, and wonders whether both belong in one message.

With turn-scoped system messages (beta header `mid-conversation-system-clear-at-2026-08-21`), they are two separate entries. The user turn carries nothing but the tool results. Directly behind it comes the nudge, as a system entry that the Claude API clears when a later user message exists:

```python
BATCH_NUDGE = (
    "First privately list what you need next; then request every item "
    "that doesn't depend on another's result in this one response."
)

messages.append({"role": "user", "content": tool_results})
messages.append(
    {"role": "system", "content": BATCH_NUDGE, "clear_at": "next_user_message"}
)
```

`tool_results` is the list of `tool_result` blocks. Both appends repeat every round, and earlier copies of the nudge stay unchanged.